Speed and intelligence both matter when a team builds a coding tool, an agent, or an enterprise application with a clearly bounded job. On Claude Platform, the model that offers the best combination of the two for such well-scoped work defaults to `medium` effort, lower than the `high` default of Claude Sonnet 5.5. That model is Claude Sonnet 5.6, written `claude-sonnet-5-6`.